The maintainer of a code-migration bot tweaks its system prompt weekly and wonders whether each edit risks wiping the bot's team-of-agents setup. She is also planning a move to the newer configuration format. Claude Managed Agents (beta) stores that setup in the agent's `multiagent` block, and the two changes affect it in opposite ways. An `agents.update()` that leaves `multiagent` out keeps the whole stored block, so a prompt-only edit is safe and needs no copy of the block. An update that changes the block's type, such as moving an agent to `multiagent_20261001` from the other type, replaces the whole block. For that update she must send everything she wants the new block to hold. Level-by-level merging applies when `multiagent_20261001` is sent to an agent that already has that type.